Amélie, a sales operations analyst at a Claude Enterprise retailer, wants to publish her team's skill bundle as "Sales_Toolkit FR". She looks for a form field in the upload request where she can type a title and description, and finds none.

With Create Plugin (`POST /v1/organizations/plugins`) in the Claude Plugins API, those values come from the uploaded manifest, `.claude-plugin/plugin.json`. The manifest's `name` becomes the Plugin's `name`, and `display_name`, `description` and `manifest_version` are taken from the manifest too. Her chosen title would be rejected as a `name`: uppercase letters, spaces, underscores, and other punctuation are not allowed. A valid `name` uses lowercase letters from any alphabet, digits, and hyphens, up to 64 characters, so `sales-toolkit-fr` passes, and so would a lowercase name with accented letters. The Plugins API is restricted to Claude Enterprise organizations, not Claude Console organizations or those with HIPAA readiness enabled.